**`BucketRegion`, `KeyArn`, `BucketName`, `TemplateVersion`**

`BucketRegion` reports one region that applies to both the bucket and its KMS key. It is one of four outputs, other than role ARNs, in the Amazon S3 Terraform setup file for Enterprise Frontier Safeguards (EFS). `KeyArn` gives the ARN of the KMS key that encrypts the bucket, `BucketName` gives the bucket, and `TemplateVersion` gives the version of the file.

```hcl
output "BucketRegion" {
  description = "The region of the bucket and key."
  value       = local.region
}
```